Reaching the budget in the middle of a large review can leave a Claude Managed Agents (beta) session looking stopped while its job is incomplete. The workflow run doing the review (an execution of a multi-agent program that the agent wrote) is paused, not ended. Because paused runs don't keep a session `running`, an idle event arrives, and in this case its stop reason is `budget_reached`. A client that reads any idle as success would report too soon. Completion has to wait for the run's own ending event, `workflow_run.status_ended`.